Compacting is what Claude Desktop on Claude for Government calls the step taken when a conversation or task gets long: Claude summarizes the earlier part to make room and carries on from the summary. When it happens depends on the context window, the amount of conversation Claude keeps in view at once. With a window of about one million tokens (1M), compacting comes later than with a window of about 200,000 tokens (200K).